The security baseline of the Zoom plugin's Meeting SDK Electron setup guide includes a rule for raw data: "Gate any raw data transport with encryption and access controls." The word "any" makes the rule apply to every raw data transport in the integration, and it names two protections together, encryption and access controls. It is the second of three baseline items in the guide, which belongs to the partner-built Zoom plugin in Anthropic's knowledge-work-plugins repository.